A platform administrator runs a collector that gathers metrics and logs from every internal service, and the new procurement agent is the only one missing from it. The agent is built on the Claude Agent SDK, whose OpenTelemetry export is switched on through environment variables:

```bash
export CLAUDE_CODE_ENABLE_TELEMETRY=1
export OTEL_METRICS_EXPORTER=otlp
export OTEL_LOGS_EXPORTER=otlp
export OTEL_EXPORTER_OTLP_PROTOCOL=grpc
export OTEL_EXPORTER_OTLP_ENDPOINT=http://your-collector:4317
```

The first variable enables telemetry; it carries the Claude Code name because the SDK shares the Claude Code runtime. The next two set the metrics and logs exporters to `otlp`. The fourth selects `grpc` as the protocol, and the last holds the collector's address, where she replaces `your-collector` with her own host. The setup is optional, and the agent behaves identically with telemetry on or off.